**Design note: how the contextual retrieval guide structures retrieval and measurement**

The Claude Cookbook guide "Enhancing RAG with contextual retrieval" (September 13, 2024) contains several design choices that carry over to other RAG systems built for Claude.

*Warm up, then measure.* The hybrid evaluator `evaluate_db_advanced` passes the first 10 queries of the evaluation set to `retrieve_advanced`, the function that merges semantic and BM25 results, and ignores what comes back. Pass@k, the rate at which correct chunks land in the top k, is computed afterward for each cutoff, with `[5, 10, 20]` as the default list.

*Report where results came from.* Beside the pass rate, the evaluator tracks the share of returned chunks owed to each method. In the published run on 248 codebase queries, the split was 54.6% semantic to 45.4% BM25 at k=5, 57.6% to 42.4% at k=10, and 60.8% to 39.2% at k=20. Longer result lists leaned further toward semantic search, while BM25 still accounted for about two fifths at the largest cutoff.

*Separate recall from selection.* Reranking divides retrieval into two stages. Broad retrieval gathers a surplus of candidates, and precise selection then lets a specialized reranking model score them and retain the top-k.

*Fix the oversampling ratio.* The guide's concrete pipeline turns those two stages into three steps. It retrieves 10x the needed count, such as 100 chunks for a target of 10. It sends every candidate to Cohere's `rerank-english-v3.0` model for scoring. It returns only the k results with the highest scores. Because the ratio is tied to k, the Python call is `db.search(query, k=k * 10)`, where `db` is the contextual vector database.